Reviewing a teammate's pull request, Lukas worries that a twenty-line edit might be unsafe because of how other files call the changed function. Reading only the modified lines would not tell him.

Scan Changes, an option of the Claude Security plugin for Claude Code (in beta), points the same analysis used by the whole-repository Scan Codebase option at a narrower target: a pull request, a single commit, or the changes on a branch. Its research agents still read the whole repository for context rather than the diff alone, so the files surrounding the edit are part of what they examine.

Lukas runs `/claude-security` in Claude Code, chooses Scan Changes, and directs it at the pull request.